**Our Agent Skill currently says "write Python to check the fields, then run it." It works, so is there any reason to change it?**

There are two reasons: determinism and token cost. Write the check once, bundle it in the Agent Skill as a script such as `validate.py`, and have the instructions in `SKILL.md` mention it. Claude then runs that file through bash.

A ready-made script provides a deterministic operation, since the code that runs is the code you shipped. It is also far more efficient than having Claude generate equivalent code during the task. The bundled script's code never loads into the context window, and only its output, such as "Validation passed" or an error message, consumes tokens. The same applies to a utility like `fill_form.py`.